**Finding daily plugin installs and invocations through the Claude API**

An organization that wants to see install and invocation usage for each of its plugins on a particular day can retrieve it from the Claude API's organization analytics, which is in beta. The data is reported plugin by plugin for the chosen day, and it is paginated, so it is read one page at a time. The operation that provides it is named Get Plugin Usage, and its method and path are:

```
GET /v1/organizations/analytics/plugins
```